**Missing todo tools on newer models in Claude Code**

If TodoWrite or the TaskCreate/Get/Update/List tools are absent from a Claude Code session, the model in use may explain it. Starting with version 2.1.233, Claude Code stopped offering these todo/task-tracking tools on Mythos 5, Fable 5, Sonnet 5, Opus 4.8 and models newer than those. Users who want them available again can set `CLAUDE_CODE_ENABLE_TODO_TOOLS=1`.